# Pre-launch checklist: latency in an application built on the Claude API

Work through these items once your prompt already produces good results.

**☐ We know what we are reducing.** Latency is the time between handing the model a prompt and getting its output: processing plus generation. Model size affects it, and so does prompt complexity. The infrastructure behind the model and behind the point of interaction plays a part too. The remaining items cover three remedies: a faster model, fewer tokens and streaming.

**☐ The model matches the job.** Claude models differ in capability and in performance characteristics. Write down how much speed and how much output quality the feature requires, then choose the model that fits best. Few changes lower latency as directly. For speed-critical features, that model is Claude Haiku 5.5 (`claude-haiku-5-5`).

**☐ The prompt carries no dead weight.** Responses come faster when there are fewer tokens to process and to generate, so trim both the input and the expected output while keeping performance high. Delete repeated rules and details that the task doesn't need.

**☐ The prompt is still clear to an outsider.** Claude Haiku 5.5, like other Claude models, lacks context on your use case and might miss an inference you intended if the instructions are vague. Reread the trimmed version with that in mind.

**☐ We compared more than one version.** Token count, prompt clarity and output quality trade off against one another, and finding the right balance may take some experimenting.

**☐ The client uses output as it arrives.** With streaming enabled, the response starts flowing before it is complete, so the application can update its interface or run other tasks in parallel instead of waiting for the end.